**Our incident responders sometimes need more access as well as more budget. What's a clean way to grant that temporarily in Claude Enterprise?**

*I already raise their caps with the Spend Limits API, but that only covers the money side.*

Set up an incident-responders group ahead of time, with a custom role that grants the broader access. When an incident opens, add the responder to that role-based access control (RBAC) group for its duration. In the Python SDK's `beta` namespace, using an Admin API key with the scopes for every API your workflow calls:

```python
import anthropic

client = anthropic.Anthropic()

membership = client.beta.organization.rbac_groups.members.add(
    "rbac_group_01UvWxYzAbCdEfGhIjKlMn", user_id="user_01AbCdEfGh"
)

print(membership.user_id, membership.rbac_group_id)
```

The group ID goes first, and the member is passed as `user_id`. The response carries `user_id` and `rbac_group_id`. Take the member out of the group when your incident system marks the incident closed.